# Tasks that Claude suggests in the Claude Desktop Code tab

Claude Code runs in the Claude Desktop app as the **Code** tab, where each conversation is a session with its own chat history. While working on your request, Claude sometimes notices something worth fixing outside what you're working on. It proposes that work in the chat. If you want it done, you decide whether it runs in a separate session or in the session you already have open.

The controls depend on which Desktop layout you see. On the current layout, in local, SSH, and cloud sessions, the suggestion offers these buttons:

- **Start session** runs the task in a separate session. Click **Options** before it if you want a different environment, model, worktree, or permissions. When the suggestion comes from a local or SSH session, the new session uses that session's environment by default and is listed beneath it in the sidebar.
- **Start all** applies when Claude proposes more than one task together. Each task gets its own session, so they run in parallel.
- **Do it here** keeps the work in the current session by sending it to Claude as a message.

The earlier layout presents a **Suggested task** card. Its main button carries a label such as **Send to cloud** or **Start with worktree**, and clicking it runs the work where the label says. The remaining choices, **Do it here** among them, are behind the caret next to that button.